"At both grains" is how the pre-meeting skill of Claude for Financial Advisors describes its pull of open CRM tasks and action items. The two grains are the household record's own items and the items of each person contact. The skill asks for both because a CRM household is often itself a record with its own id; in Wealthbox, that record is a contact. Tasks linked to the household are invisible to lookups that cover only the individual contacts.